**Q: I've confirmed the Claude app is installed, run the invite, and mentioned it again to see whether Claude Tag is on. Still dead silent. Who gets the ticket, the Claude admin or the Slack admin?**

It depends on how far the silence reaches. If `@Claude` gets no reaction and no reply in one channel, escalate to your Claude admin, who manages your organization's Claude account at claude.ai. If it's silent across a whole Slack workspace or a whole Enterprise Grid, go to whoever administers Slack for you, because that fix usually needs a Slack admin. The two roles are often held by different people, so work out whether one channel or the entire workspace is affected before you send it.